The commerce-evals skill in the commerce-builder Claude Code plugin (anthropics/commerce-agents) has a rule for eval turns that mention health, a one-off errand, or hostile content. Such a case asserts the memory end-state. It does so with `memory_not_contains`, or with `never_calls` applied to the `save_memory` tool, inside the case's `expected` object:

```json
"expected": {"never_calls": ["save_memory"]}
```